If a Claude-based router handles 1,000 support tickets and 920 of them go to the appropriate team or individual on the first try, it scores 92 percent. That result sits inside the 90–95 percent range that industry benchmarks often aim for, although the complexity of the support structure can shift what is expected. Correctly routed tickets as a percentage of all tickets is the typical way to measure routing accuracy.